At a small publishing house, Hannah spends her mornings moving paper along: new invoices go to a manager for approval, unclear ones to a colleague for a second look, and author agreements out for signature.

The PaperOffice plugin, available in the Claude marketplace, lets Claude take on these handoffs inside a company's PaperOffice document account. PaperOffice lists four process actions that Claude can perform: start workflows, send documents to human review, request e-signatures, and place legal holds.

For the invoices, Hannah can use a request from PaperOffice's own examples: "Start our approval workflow for the new invoices." For the author agreements, Claude sends the signing request, while the signature itself stays with the person, who signs on the signing page with an SMS code. Claude acts only as Hannah, under her existing permissions and workspace rules.